At a veterinary-scheduling startup, the ticket "let clinics cover their own AI costs" has been assigned to a new back-end hire. The plan is for the founder to click through the first screen and hand the remaining configuration to the hire, who isn't an administrator of the company's Claude organization.

That handoff doesn't match the requirements. The ticket calls for Linked billing, a beta Claude API feature in which customers pay for a product's Claude usage through their own Claude organization. Setting up the OAuth app for it takes the Admin role in the developer's Claude organization at every step, not only at creation.

Creating the app, configuring client authentication, and choosing the operator service account therefore all fall to someone who holds Admin. The startup should assign the whole Claude Console setup to such a person.